Rafael's onboarding script installs Claude Code plugins by their short names. A plugin published this morning isn't found by the script, although a coworker installed it by typing the same short name inside a session.

The two install commands treat a bare `name` differently. `claude plugin install` in the shell refreshes nothing and reads the cached catalogs, which are Claude Code's local copies of each marketplace's plugin list. `/plugin install` in a session refreshes only the marketplaces that have auto-update on, and only after the lookup misses. That explains the coworker's success if the marketplace has auto-update on.

Rafael should include the marketplace in his script:

```bash
claude plugin install name@marketplace
```

This form refreshes the named marketplace before the lookup, apart from a few skip cases such as `CLAUDE_CODE_DISABLE_NONESSENTIAL_TRAFFIC` being set.